Last quarter a finance controller approved a cheaper AI configuration and watched the bill drop. Now her staff complain that they spend afternoons fixing outputs and rerunning jobs, and she suspects the saving is not real.

Deloitte counts this kind of cost. When it evaluates a model, it includes the time people spend reviewing and correcting the work, not only the price of the answer. Carl Bennett, CIO of Deloitte Consulting LLP, put it this way: "If we pay less for an answer but have to run it again or spend more time fixing it, the job can still cost us more." The practice appears in Anthropic's article "How to evaluate new models: four best practices from six teams." Applying it, the controller would add reruns and staff correction time to each configuration's total before comparing them.